An "unknown field" or "invalid enum" error from a TRES GraphQL query or mutation can come from schema drift, since field names, enum values and argument shapes may change. The prescribed response is schema introspection: call `introspect(<TypeName>)` or `build_query(<operationName>)`, then correct the request, and do not guess. Claude receives this instruction from tres-invoice-bill-matching, the skill in the TRES Finance plugin for Claude Code that matches ledger transactions to ERP invoices and bills.